**Timeline: Code w/ Claude 2026 Tokyo, selected agenda entries**

Times below are in Japan Standard Time (JST), as listed on the agenda for Code w/ Claude 2026 Tokyo.

- **08:30–09:30.** The day was set to begin with check-in and breakfast.
- **09:30–09:45.** Boris Cherny of Anthropic was scheduled to speak at the Community general session, a 15-minute slot on the Founder stage.
- **10:00–10:30.** The Founder stage listed "Building AI-native across industries with NTT, Mizuho and Mercari". Its speakers were Takashi Ebihara of NTT Inc, Tatsuto Fujii of Mizuho Financial Group, Inc. and Carlos Donderis of Mercari.
- **10:00–10:45.** Jason Schwartz of Anthropic was listed for the workshop "How we Claude Code", which started at the same time as the NTT, Mizuho and Mercari session.
- **11:00–11:45.** The workshop "Ship your first Managed Agent" followed, led by Koki Yoshida of Anthropic.
- **12:00–12:45.** Sam Jiang of Anthropic had the workshop "Agents that remember". This slot fell inside the lunch period, which ran from 11:45 to 13:30.
- **15:00–15:45.** Liam Plambeck of Anthropic led "Agent Battle: Mine the most diamonds in 45 minutes", a workshop whose slot matched the 45 minutes in its title.
- **15:30–16:00.** Jarred Sumner of Anthropic was scheduled on the Founder stage with "Rewriting Bun in Rust".
- **15:45–18:00.** The closing reception was the last item on the agenda, and its first 15 minutes overlapped the end of Sumner's slot.